**Walk me through four requests after a history change**

*Claude Sonnet 5.5, Claude API. Two thinking blocks exist, then my code alters something before them. Which blocks survive?*

Request 1 is rejected with a 400 error, because blocks 1 and 2 fail the prefix check on the content before them. Suppose you then send `thinking.block_binding.prefix_mismatch_behavior: "drop_block"` with the beta header `anthropic-beta: thinking-binding-controls-2026-08-01` every time, and nothing else changes:

- Request 2 drops blocks 1 and 2, and block 3 is new.
- Request 3 drops 1 and 2 again, keeps 3, and block 4 is new.
- Request 4 drops 1 and 2, keeps 3 and 4, and block 5 is new.

The `input_transformations` array lists each block the API dropped. If your code makes a change on every turn, every turn loses the thinking from earlier turns instead.